**Someone removed our MCP tunnel in Claude Enterprise by accident, and now the tunnel client logs `invalid credential`. How do we unarchive it?**

You can't. Removing a tunnel archives it, archiving is permanent, and a tunnel client for an archived tunnel logs `invalid credential`. To get running again, create a new tunnel with the Helm setup or the Docker Compose setup.

If the tunnel turns out not to be archived, the message has other causes. One is that your plan or a compliance configuration rules out tunnels, which is something to raise with your Anthropic account team. A wrong tunnel ID or another tunnel's connect token also produces it.